Preparing a lunch talk for colleagues on a music-notation editor, a developer wants a slide listing what Claude Code gives up when prompts aren't stored. A search turns up code.claude.com/docs/en/zero-data-retention, which covers disabled features. Whether that list belongs on the slide depends on how the team accesses Claude Code.

The page documents ZDR for Claude Code on Claude Enterprise, a zero data retention (ZDR) offering, including its disabled features and how to request enablement. It applies to Claude Enterprise organizations only.

This team uses pay-as-you-go API keys from a Commercial organization. Its Claude Code use is covered by a different offering, the Legacy ZDR arrangement for the Claude API, provided the organization has one. The Enterprise page does not describe that arrangement, so the developer should not present its list as the team's situation. The contract terms or the Anthropic account representative can confirm whether Legacy ZDR is in place.